**Q: I've done plenty of OAuth work. How do MCP's server and client map onto the usual OAuth roles?**

Under the Model Context Protocol (MCP) authorization specification, version 2026-07-28, which covers HTTP-based transports, the mapping is direct. A protected MCP server plays the OAuth 2.1 resource server: it accepts protected resource requests that carry access tokens and responds to them. The MCP client plays the OAuth 2.1 client, sending those protected resource requests on behalf of a resource owner. Issuing tokens belongs to a third role, the authorization server, which deals with the user when needed and hands out the access tokens that the MCP server accepts.